# Copy review: announcing a listing in an Anthropic Directory

A team's Skill folder has been included in an Anthropic Directory, and a launch post is up for review. The reviewer checks it against the Anthropic Software Directory Terms. These terms cover any MCP server, Skill folder, plugin, app, or other software, container, or data ("Software") submitted to any Anthropic directory, repository, surface, or similar offering ("Directories").

**Draft line 1:** "We have partnered with Anthropic to launch our Skill."

Remove this line. Inclusion in a Directory creates no partnership, employment, or agency relationship with Anthropic. Submitters also may not make any statement about the Anthropic Services that suggests partnership without Anthropic's prior written approval, which this team has not obtained.

**Draft line 2:** "Endorsed by Anthropic."

The same restriction covers statements that suggest endorsement or sponsorship by Anthropic, so this line also needs prior written approval.

**Draft banner:** the team's logo beside Anthropic's logo.

The author argued that Anthropic shows the team's logo, so the reverse should be fine. The permission runs one way. By submitting, the team granted Anthropic a non-exclusive, royalty-free, worldwide license to display its name, trademarks, logos, and other branding associated with the Software in Directories. That license serves to identify and promote the Software, the Directories, and the Anthropic Services to users and the public. The listing grants the team no rights to Anthropic's name, trademarks, or intellectual property, and the team must comply with Anthropic's Trademark Guidelines at all times.

**Reference note:** the author's checklist cites the Anthropic MCP Directory Terms and Conditions. That is the prior version, so the checklist should point to the Anthropic Software Directory Terms.